**Surely every Claude model ran at the same effort in the deep research test?**

I've been reading Anthropic's DeepResearch Bench II results as a like-for-like comparison at `high`.

**Answer:** They didn't. Effort, the setting that trades cost for intelligence, varied by model in the November 3, 2026, measurement. Claude Sonnet 5.5 ran only at `high` and Claude Opus 5.5 only at `medium`, while Claude Fable 5.1 and Claude Fable 5.2 each ran at `low`, `medium`, and `high`. All of them used the Messages API with adaptive thinking. One more difference matters: Sonnet 5.5, Opus 5.5, and Fable 5.1 were released models with the production safety classifiers on, whereas Fable 5.2 was tested before its release on 46 of the 50 tasks, leaving out the four biology tasks.